**Control plane and data plane in Claude Managed Agents (Go)**

Claude Managed Agents, reached through `client.Beta` in the Anthropic Go SDK, treats an agent as a persistent object. The agent holds the `Model`, the `System` prompt and the `Tools`. A session is started against an agent, and it cannot be created until that agent exists.

Persistence divides the work into two parts. The control plane covers creating and updating agents and environments. The data plane covers running sessions with an agent ID that was stored earlier. Anthropic recommends giving the control plane to the `ant` command-line tool: describe agents and environments in version-controlled files and sync them with `ant apply`. Application code then handles only the data plane.

In practice, an agent is created a single time, its ID is saved, and each later call to `client.Beta.Sessions.New` receives that same ID. The code that serves user requests has no reason to call `client.Beta.Agents.New`. When an application must provision programmatically, creating the agent in Go code is valid, but in production that call belongs in setup and stays out of the request path.

The session names its agent through the `Agent` field of `anthropic.BetaSessionNewParams`. The simplest value for that field is the ID as a string:

```go
Agent: anthropic.BetaSessionNewParamsAgentUnion{OfString: anthropic.String(agent.ID)}
```

Here `agent` is the value returned by `client.Beta.Agents.New`. A service that reads the stored ID passes that string in place of `agent.ID`.